**Rejected criteria in a rubric draft**

Rejected criteria are the grading rules that were considered for an eval of a Claude-powered app and then left out. They belong in the rubric proposal beside the rules that were kept, with a line on why. The list serves the reviewer, usually the app's owner, who can pull a dropped rule back in. Without it, the reviewer is left to wonder whether a missing criterion ever crossed the author's mind.